**Worked example: finding the origin of a Slack channel's reply mode with Terraform**

Suppose a team wants to know whether one Slack channel stores its own reply mode, the setting for how Claude takes part in that channel. The Anthropic Terraform provider, in public beta, answers this through the `anthropic_beta_claude_tag_slack_channels` data source.

```hcl
data "anthropic_beta_claude_tag_slack_channels" "one" {
  slack_workspace_id = "T0123ABCD"
  slack_channel_id   = "C0456EFGH"
  include_inherited  = true
}

output "reply_mode_levels" {
  value = data.anthropic_beta_claude_tag_slack_channels.one.items[*].sources.reply_mode
}
```

Both arguments use Slack's own identifiers, here the documentation's sample values. The same kinds of identifier come back in each item's read-only `slack` block, where `channel_id` starts with `C` or `G` and `workspace_id`, for the workspace the channel is in, starts with `T`.

Setting `include_inherited` to `true` makes `settings` hold what applies in the channel once the settings levels above it are taken into account. The output reads from `sources`, the read-only block that names the level behind each value. Its six members are `enabled`, `environment_id`, `guest_policy`, `instructions`, `model` and `reply_mode`, and this example selects the last.

Two results are possible for a channel that is set up. If the channel stores a reply mode, `sources.reply_mode` names the channel. If it stores none, then with `include_inherited=true` the member is `default`.

The mode itself is in `items.settings.reply_mode`, which has four options: `always_awake`, `automatic`, `mention_only` and `thread`. The schema lists no nested attributes for any of the four. The `default` and `slack_default` levels under `sources.enabled` and `sources.environment_id` are similarly listed without nested attributes.